**Generalizing rubric criteria**

Generalizing a criterion means rewriting a specific request as the principle behind it before it enters the rubric, the list of criteria used to grade outputs in an eval of a Claude-powered app. When the app's owner says "it shouldn't cite Wikipedia," the rubric should read "cites credible sources" instead of hard-coding one domain. A companion check goes through the list to confirm that no two criteria score the same underlying thing twice.